**Decoding `Input should be a valid string` in fallback credit**

```text
fallback_credit_token: Input should be a valid string
```

Two conditions together cause this 400 `invalid_request_error` on Claude Platform: the credit token was sent as an object, and the request lacks the `fallback-credit-2026-07-01` beta. Fallback credit is the beta feature that lets a refused request be retried on another model without paying to cache the conversation twice. Changing either condition fixes the error. Add that beta to the request, or send the token as a plain string.